A mentoring app at a software studio shows each apprentice a count of their own Claude sessions. The remote numbers narrowed neatly to one person, and the developer is now hunting for the matching option for local sessions.

No such option exists. In the Compliance API, the local session list offers no user filter and no organization filter. The remote session list differs, accepting both `user_ids[]` and `organization_ids[]`.

For local sessions the app does the attribution in its own code. It retrieves the list, reads `user.id` on each session object, and groups sessions by that value. To put a name to each group, it compares the ID with the `user_...` identifiers from `GET /v1/compliance/organizations/{org_uuid}/users`, which also returns `full_name` and `email` for active members and requires the `read:compliance_user_data` scope.